**Q: MCP connector in Claude Managed Agents: which part goes on the agent, which on the session, and what happens when a credential changes?**

The MCP servers are declared on the agent. The credentials come from vaults and are injected at the session. Vaults are one of the four pieces of the Managed Agents architecture, alongside agents, sessions and environments.

For changing credentials, look to the vault. Vaults support creation, adding a credential, rotating a credential, OAuth refresh, and archiving. A replaced credential falls under rotation, and OAuth refresh has its own documented shape.

Two pages of the Managed Agents docs on platform.claude.com apply here. MCP Connector covers the server declaration and the injection, and Vaults covers the vault operations.